The site safety check of the built-in browser in Claude Desktop on third-party (3P) skips some internal sites in version 20.24353.0 or later. The browser doesn't send Anthropic a site's address if the name has no public domain, such as `wiki.acme.corp`, or if the device finds the site only at private IP addresses. An internal site under a public domain, such as `wiki.example.com`, does have its address sent if the name has a public IP address or the device can't look the name up, for example because the VPN is off or only the organization's proxy knows the name.